**Q: Second person or third person: does phrasing matter when I write instructions meant for the advisor model?**

It matters a lot. With Claude's advisor tool (beta on the Messages API, type `advisor_20260301`), the advisor model receives your system prompt and user messages as quoted context about the executor model's task. Instructions that speak to the advisor directly are followed much more reliably than third-person descriptions of how it should behave.

Of the placements Anthropic tested, a line in the user message worked best:

```text
(Advisor: please keep your guidance under 80 words. I need a focused starting point, not a comprehensive plan.)
```

Have your agent framework prefix the line once and keep it there. The word limit is soft, and the advisor can exceed it.